The **Token endpoint** and **Registration endpoint (optional)** fields have an origin rule in **Tunnel OAuth configuration**, the OAuth URL setting on Claude Enterprise MCP tunnel connectors. They accept a URL under `tunnel.anthropic.com`, or a public `https://` URL that Claude can reach and that shares the origin of **Authorization endpoint**. Origin means scheme, host and port together. No other URL is accepted, because these are the addresses where Claude sends the token exchange and the client credentials.